Late on launch day, a web engineer has reviewed translations that are ready to go out, plus one older translation with a mistake that should come down. She wants to take care of both without leaving her conversation with Claude.

Her team localizes with General Translation, an AI localization platform for software teams, which has its own CDN (content delivery network). The General Translation connector lets Claude publish or unpublish translations on the General Translation CDN. So she asks Claude to publish the reviewed translations and to unpublish the faulty one. Tools in this connector that publish content or change files ask for confirmation before they run, so she should expect to confirm before the new translations are published.